A research analyst has been asked to line up several hundred businesses side by side. Working through them one at a time would take too long, and his firm has no engineering group to build something for the job.

BlueFlame AI reported handling this kind of task with Claude. According to Anthropic's BlueFlame case study, the company automated the comparison of hundreds of companies simultaneously, and that comparison is one of the features its platform provides to customers. The case study also says that, with Claude, BlueFlame enabled small teams to perform institutional-scale analysis that previously required large technical departments. Both results apply to the analyst's problem: the first covers the number of companies, and the second covers the missing technical staff. BlueFlame is a small North American financial services company and a Claude Platform customer.